Existing AI impact assessments stay as they were when a team adds an entry to the use case registry in Anthropic's AI Governance plugin, and re-running them is the way to reflect the new posture. The addition does take effect for triage, because `/use-case-triage` will match against it the next time it runs. This explanation is one of the downstream examples given in the claude-for-legal skill `/ai-governance-legal:customize`.